**Pause or archive? I need an hourly deployment on Claude Models on Google Cloud (Anthropic managed) to quit launching sessions, and pulling Google Cloud access did nothing.**

That result is expected: revoking Google Cloud access does not stop a scheduled deployment in Claude Managed Agents (beta). You have to act on the deployment itself.

- **Pause** blocks new scheduled runs but still allows manual runs.
- **Archive** ends the schedule permanently.

Choose pause if you only need scheduled runs held off and manual runs are acceptable, and archive if the schedule is finished for good. Neither option touches sessions that are already running. Those keep going after a pause or an archive, so send `user.interrupt` by itself to each one you want stopped. A running tool call can complete first.